The owner of a food truck wants a short post announcing a new lunch location, but she is unsure what such a post needs beyond the address.

She can use the draft-content skill from the marketing plugin in Anthropic's GitHub repository anthropics/knowledge-work-plugins. For a social media post, the skill has the user specify the platform: LinkedIn, Twitter/X, Instagram or Facebook. That choice matters because the skill calls for a format and length appropriate to the platform.

Whichever one she picks, the post is to have a hook in the first line and a call to action or engagement prompt. Claude is also to suggest 3-5 relevant hashtags, and to keep emoji use appropriate to both the brand and the platform. She could start like this:

```
/draft-content Facebook social media post about our new lunch location
```